**`Error retrieving file: File not found` (Claude Skills downloads)**

This error means that downloading a file generated by a Claude Skill failed. The October 2025 Claude Cookbook Skills introduction (Python SDK, beta) warns that such files may have a limited lifetime on Anthropic's servers, so they should be downloaded immediately after creation. Two further checks apply: the `file_id` must be extracted correctly from the response, and the Files API beta must be in the `betas` list.

```python
betas=["code-execution-2025-08-25", "files-api-2025-04-14", "skills-2025-10-02"]
```